**Q: Am I right that one call in the Zoom Video SDK UI Toolkit both joins the session and draws the video interface? And can my code find out when the session opens or closes?**

That's right. Calling `uitoolkit.joinSession(container, config)` joins the session and renders it into the container element, where `config` is the object holding the JWT, session name, user name and feature options. Two other methods register callbacks: `uitoolkit.onSessionJoined()` for joining and `uitoolkit.onSessionClosed()` for closing. The React example in the partner-built Zoom plugin for Claude passes the `div` held in `containerRef` as the container and logs each event:

```typescript
uitoolkit.joinSession(containerRef.current, config);

uitoolkit.onSessionJoined(() => console.log('Joined'));
uitoolkit.onSessionClosed(() => console.log('Closed'));
```